**Printing the answer: which block type to match**

*Question:* `message.Content` from the Go tool runner isn't a string. How do I print Claude's text? My editor suggests both `TextBlock` and `BetaTextBlock`, and I figured they were interchangeable.

*Answer:* They aren't, and the one to match is `anthropic.BetaTextBlock`. In the Anthropic Go SDK, the beta tool runner's `RunToCompletion` returns a `*BetaMessage`, and its `Content` is a `[]BetaContentBlockUnion`. Each element is a union that you narrow to a concrete type with `AsAny()` in a type switch:

```go
for _, block := range message.Content {
    switch block := block.AsAny().(type) {
    case anthropic.BetaTextBlock:
        fmt.Println(block.Text)
    }
}
```

The runner's content uses Beta-namespace types, so the non-beta `TextBlock` is the wrong case here.